**Q: Results for Gradient Labs with Claude: what were the headline numbers?**

Anthropic's customer case study on Gradient Labs, which builds AI customer support for financial institutions, reported two headline figures. The first was a resolution rate of 80-90% for automated customer support, where resolution means handling a query end to end without human intervention. The second was customer satisfaction outcomes as high as 98%. The satisfaction number is phrased as a high point ("as high as 98%"), while the resolution number is given as a range. Both are presented as results that Gradient Labs achieved with Claude.